**Why a Claude response on Bedrock can have two parts**

Code that expects a single block of text from Claude on Amazon Bedrock may instead receive a pair of parts. One holds the model's internal thinking process and is called the reasoning content part. The other, the text part, holds the answer the user actually asked for. This two-part structure is what enabling extended thinking produces, since the feature has Claude work through the problem before it writes its reply. To read the reasoning on Claude Opus 5 or Claude Sonnet 5, the request must ask for it with `display` set to `summarized`.